**Installing a plugin for members while letting them remove it**

To give Claude Enterprise members an organization-owned plugin by default and still let them take it off, use `auto_install`. If removal must be impossible, use `required`. A plugin that members install only on request is `available`, and one they should not see is `not_available`. These four values are the installation settings of the Plugins API. Look for them under `installation_preference`, and on plugin and marketplace objects under `organization_installation_preference` and `default_installation_preference`.